**Q: If I have Claude for Manufacturing close an NCR in its Quality Register, that closes it in our plant's quality system too, doesn't it?**

It does not. Closing an NCR (nonconformance write-up) in the register changes only the register, and the skill is told to say that the NCR itself is closed by whoever owns it.

Within the register, closing is the user's decision. For now you tell the skill, for example:

> *close NCR-2026-0141*

The skill then sets that row's status to `closed`, records who said so and when, and republishes the page. Claude for Manufacturing offers no in-page editing of the Quality Register, so the change is made by asking the skill and not by altering the page.